**Pillow user here. How many lines does it take to bring a scanned A4 page down to what Claude processes?**

One, given Anthropic's Python size helper. With `image` as your loaded Pillow image, `image.resize(resized_size(*image.size))` unpacks the current width and height, computes Claude's target, and resizes to it. Under the helper's defaults, which are the standard resolution tier's limits, a 1075×1520 A4 scan becomes 924×1307. For a high-resolution-tier model, pass `max_edge=2576, max_tokens=4784`.

```python
import math


def count_image_tokens(width: int, height: int) -> int:
    return math.ceil(width / 28) * math.ceil(height / 28)


def resized_size(
    width: int,
    height: int,
    max_edge: int = 1568,
    max_tokens: int = 1568,
) -> tuple[int, int]:
    def fits(w: int, h: int) -> bool:
        return (
            math.ceil(w / 28) * 28 <= max_edge
            and math.ceil(h / 28) * 28 <= max_edge
            and count_image_tokens(w, h) <= max_tokens
        )

    if fits(width, height):
        return (width, height)
    if height > width:
        resized_h, resized_w = resized_size(height, width, max_edge, max_tokens)
        return (resized_w, resized_h)

    aspect_ratio = width / height
    lo, hi = 1, width
    while lo + 1 < hi:
        mid = (lo + hi) // 2
        if fits(mid, max(round(mid / aspect_ratio), 1)):
            lo = mid
        else:
            hi = mid
    return (lo, max(round(lo / aspect_ratio), 1))


resized = image.resize(resized_size(*image.size))
```